Viewers who want a build's authors to take them through it, and to answer their questions in real time, can get that from a series of live sessions that Anthropic runs. The sessions rest on Claude Cookbook, a library of guides and runnable examples for building with Claude that is free and open. The series is named Cooking with Claude.